**Catching citation gaps before a report is finished**

Four kinds of citation gap must be repaired before an earnings preview counts as final. A figure in the body may be missing its `<a href="#ref-N" class="data-ref">` wrapper, which links it to an appendix row. An appendix entry may say only "S&P Capital IQ" without naming the function call behind the number. The inputs of a derived value's formula may be unlinked, or a finding from Kensho search may have no URL. Looking for these is the completeness check that Claude is told to perform by earnings-preview-single, a skill in the partner-built S&P Global plugin in anthropics/financial-services.